Before wiring Claude into a flashcard app's Go backend, a developer wants a smoke test: send one question, get one answer, fail loudly otherwise.

In the Anthropic Go SDK, a single Messages request is made with `client.Messages.New`, where `client` comes from `anthropic.NewClient()`. It takes a context and an `anthropic.MessageNewParams` struct holding the output limit, the messages and the model:

```go
message, err := client.Messages.New(context.TODO(), anthropic.MessageNewParams{
	MaxTokens: 1024,
	Messages: []anthropic.MessageParam{
		anthropic.NewUserMessage(anthropic.NewTextBlock("What is a quaternion?")),
	},
	Model: anthropic.ModelClaudeOpus5_6,
})
if err != nil {
	panic(err.Error())
}
```

`anthropic.NewTextBlock` wraps the question, and `anthropic.NewUserMessage` makes it a user turn. The `err` check comes before any use of `message`. `MaxTokens` deserves attention, because the SDK doesn't verify required body fields: left unset, it is sent as `0`, which the API can accept and answer with no output.